**JetBrains' Kotlin Language Server in Claude Code**

JetBrains' official Kotlin Language Server, together with technology from IntelliJ IDEA, can supply Kotlin language intelligence inside Claude Code. Developers looking for a way to bring that JetBrains tooling into their Claude Code sessions will find it in the Claude plugin marketplace, where the plugin powered by this server is listed as Kotlin LSP.